Risk management and data governance are two of the EU AI Act's requirements for "high-risk" AI systems, as summarized in Anthropic's Enterprise AI Transformation Guide for Life Sciences. Risk management systems need documented assessments and mitigations across the system lifecycle. Data governance must keep training and reference data relevant, representative and free from bias. The guide presents both for organizations operating in Europe or serving European patients.